**The format mismatch between UI frameworks and Zoom frames**

Most UI frameworks want RGB or RGBA, yet raw video from the Zoom Video SDK comes in YUV. Because Linux has no built-in Zoom rendering, the application itself must close that gap before it can display anything. The Zoom plugin's Linux guide in Anthropic's knowledge-work-plugins repository gives this mismatch as the reason for a mandatory step between receiving a frame and rendering it: YUV-to-RGB conversion.